**Q: What's `max` effort even for on Claude Fable 5.2?**

It has two uses. The first is measuring the ceiling of what Claude Fable 5.2 can do. The second is the rare task where neither time nor tokens matter, and the most reasonable examples are open-ended problems such as scientific discovery and mathematics.

`max` is the top of the effort scale, above `low`, `medium`, `high`, and `xhigh`. Turns at `max` are slow, and they use many more tokens than turns at `xhigh`. An attempt at an open mathematical problem is a sensible fit. For a product where users wait on replies or token use is a concern, choose a lower level, starting from `high`, the default on the Claude API.